**Finding out where a deal stands from the team's own channel**

Information about a deal often sits in two places: the record in the CRM and the team's discussion of the account. A sales team that wants both in a single status answer can get it by asking in the channel where that discussion happens. The product that does this is Claude Tag, the @Claude a team adds to a channel. Once the CRM is connected to the channel, it draws on the record and the conversation together.